The `scribe` skill in the Zoom plugin for Claude warns about the costs of browser microphone pseudo-streaming, the pattern of uploading short audio chunks to Zoom AI Services Scribe and appending their transcripts. It names four drawbacks that the pattern adds: repeated upload overhead, chunk-boundary drift, browser codec/container variability and transcript stitching complexity.